Dana, a technical writer, learns best from finished work and wants models to study before authoring reusable Claude Code instructions. The skill-development skill in Anthropic's plugin-dev plugin points to three sibling skills, each demonstrating strong triggering and progressive disclosure (a lean main file with detail kept elsewhere):

- **hook-development** has trigger phrases such as "create a hook" and "add a PreToolUse hook", a 1,651-word SKILL.md, 3 references/ files, 3 examples/ of working hooks, and 3 scripts/ utilities.
- **agent-development** has triggers such as "create an agent" and "agent frontmatter", a 1,438-word SKILL.md, references that include the AI generation prompt from Claude Code, and complete agent examples.
- **plugin-settings** has the triggers "plugin settings", ".local.md files" and "YAML frontmatter", references showing real implementations (multi-agent-swarm, ralph-loop), and working parsing scripts.

All three ship in the same plugin-dev plugin.